One customer's conversation in a bookkeeping assistant on Claude Opus 5.6 is stuck: since a tool description was reworded, every new message returns a 400 error. The returned thinking blocks fail the prefix check, which compares `system`, `tools`, and earlier messages with what preceded them, and they stay invalid while the change is in place.

To recover, send `"drop_block"` on that conversation's later requests, with the beta header `thinking-binding-controls-2026-08-01`. The `thinking` value in Python is:

```python
thinking={
    "type": "adaptive",
    "block_binding": {"prefix_mismatch_behavior": "drop_block"},
}
```

The API drops the invalid blocks and the request succeeds. Because the setting acts only on the request that carries it, each later request in that conversation needs it. The dropped blocks aren't billed, but dropping thinking can cost more. The developer shouldn't switch it on across all conversations to hide errors.